# How to connect a Claude Code self-hosted runner to an authenticating proxy

These steps apply to Claude Code self-hosted environments (public beta, Team and Enterprise plans), where a runner is the process you deploy to run cloud sessions in your network. Use them when your corporate egress proxy demands a `Proxy-Authorization` header on each connection and the token changes too quickly to be written into the proxy URL.

1. **Check the version.** The two flags below need Claude Code v2.1.238 or later.

2. **Set the proxy URL as usual.** Put an `http://` or `https://` URL in `HTTPS_PROXY` or `HTTP_PROXY`. Upper-case and lower-case spellings both work. `ALL_PROXY` is not consulted, and without a valid URL in one of the two variables the runner will not start.

   ```bash
   export HTTPS_PROXY=http://proxy.example.com:8080
   ```

3. **Pick one source for the header value.** If you generate the token on demand, pass `--proxy-authorization-command <command>`; the runner executes the shell command and takes its trimmed stdout, such as `Bearer <token>`, as the value. If a separate process rewrites the token in place, pass `--proxy-authorization-file <path>`; the trimmed file contents become the value. Each flag has an environment variable form as well.

4. **Start the runner.** It first opens a forward-proxy listener on `127.0.0.1`, and only afterward registers with the control plane. A listener that fails to start makes the runner exit. The proxy variable you set is rewritten to point at this listener, which adds the header to proxy traffic from the runner, its lifecycle hooks, and its sessions. The header value never appears in the runner's logs.

5. **Rotate without restarting.** The command is rerun, or the file reread, for every connection the listener opens to your proxy. Connections opened earlier keep working with the old token until the proxy closes them or the runner exits.